**Anthropic's three-party workflow for Agent Skills**

Anthropic's recommended workflow for developing an Agent Skill (instructions in a `SKILL.md` file that Claude loads when relevant) divides the work three ways. The developer contributes domain expertise. "Claude A," a Claude instance acting as the expert, identifies what agents need and refines the instructions. "Claude B," the agent that does real work with the Skill, exposes gaps. Each improvement is based on behavior that was actually observed, not on assumptions.